**Writing $500.00 as a spend limit value**

A $500.00 spend cap for an organization billed in USD is written as the string `"50000"`, since the value counts cents. Sending `"500"` would set a cap of only $5.00. The rule is general: take the minor unit of the organization's billing currency and express the count as a non-negative integer inside a string. That string goes in the `amount` field of Set Spend Limit, the Claude API's beta `POST /v1/organizations/spend_limits` method.